A district technology coordinator is reviewing a lesson-adapting tool. She wants to know which instructions govern its lookups of academic standards and what happens on days when the standards database isn't hooked up.

The answer is in Anthropic's GitHub repository anthropics/k12-teacher-skills, inside the `k12-lesson-differentiation` skill, which adapts an existing lesson into below, at and above proficiency-level versions. Its reference file `plugin/skills/k12-lesson-differentiation/references/learning-commons-kg.md` holds the call sequences for the Learning Commons Knowledge Graph, with one section per subject. The skill uses this file in Step 2, and only when the Learning Commons Knowledge Graph connector is available. If the connector is not connected, the file is skipped entirely and the fallback written in Step 2 of the skill's SKILL.md applies instead.